A platform team at a logistics company is building an internal admin page for agent setups. Staff need to add a new place for sessions to run, browse the existing ones, inspect one and edit it, all over plain HTTP.

These are environments in Claude Managed Agents (beta), the objects that sessions reference, and four endpoints cover the page:

```
POST /v1/environments                    # CreateEnvironment
GET  /v1/environments                    # ListEnvironments
GET  /v1/environments/{environment_id}   # GetEnvironment
POST /v1/environments/{environment_id}   # UpdateEnvironment
```

`POST` on the collection creates, and `POST` on a specific ID updates. The two `GET` calls return the list and one environment's details. Each request needs `anthropic-beta: managed-agents-2026-04-01`, an `anthropic-version` header and an API key. The Python and TypeScript equivalents are `client.beta.environments.create`, `list`, `retrieve` and `update`. Most users are advised to keep environments as version-controlled files synced with `ant apply`, which drives this same API.